So that `/termination-review` and `/hiring-review` reflect a team's own house format, severance posture and high-risk patterns instead of a generic template, Anthropic's employment-legal plugin studies the team's actual paperwork first. Claude looks at past termination checks, real examples of high-risk flags, how offer letters and standard restrictive covenants are worded, how severance agreements are laid out, and where approvals diverge from written policy. This extraction from the seed documents (the samples supplied at setup) is performed by the `cold-start-interview` skill in the claude-for-legal repository.